`remoteFileDownloads` is the Claude Desktop configuration key that chooses which files users can download to their device from an SSH host and from a Code session in WSL. It takes three values: `limited`, which allows certain types up to size caps; `all`, which allows any size and any type that the app doesn't refuse; and `none`, which allows no files. The key requires Claude Desktop 5.1231.0 or later. Earlier versions don't read it and offer at most what `limited` allows.